**Design note: organization controls introduced in Claude Code 2.1.69**

This note records which controls from Claude Code 2.1.69 (March 5, 2026) apply to a team rollout, and the limits of each.

**Policy reach.** Policy limit fetching, for example of remote control restrictions, had been limited to Enterprise. Version 2.1.69 extended it to Team plan users who sign in with OAuth.

**Bypass permissions mode in VS Code.** The permission mode picker began respecting `permissions.disableBypassPermissionsMode` from the effective Claude Code settings, with managed and policy settings included. When the value is `disable`, bypass permissions mode is hidden from the picker.

**Plugin installation.** Two additions apply. `pluginTrustMessage` belongs in managed settings and appends the organization's own context to the trust warning a user sees before installing a plugin. `pathPattern`, an addition to `strictKnownMarketplaces`, regex-matches marketplace sources that are files or directories, alongside the restrictions expressed with `hostPattern`.

**Proxy and sandbox.** Developers who run Go programs such as `gh`, `gcloud` and `terraform` behind a custom MITM (man-in-the-middle) proxy with `httpProxyPort` can use `sandbox.enableWeakerNetworkIsolation` so that those programs can verify TLS certificates. It is a macOS-only setting, so the plan cannot rely on it for other operating systems.

**Git workflow.** Claude's system prompt contains built-in instructions for commits and pull requests. A team that wants them removed has two routes from this release: the `includeGitInstructions` setting and the `CLAUDE_CODE_DISABLE_GIT_INSTRUCTIONS` environment variable.